# Troubleshooting Claude Code: the call was approved by a hook or mod, but a prompt still appears

**Symptom.** A `PreToolUse` hook (a shell command that Claude Code runs before the permission prompt) returns `"allow"`, or an installed mod handling the `tool.check` event approves the call, yet Claude Code still prompts or blocks.

**Cause 1: a permission rule matches.** For hooks in settings files or in a plugin's `hooks/hooks.json`, deny and ask rules apply regardless of the hook's answer. A deny rule blocks the call, managed deny rules included, and an ask rule prompts after `"allow"` or `"ask"`. Look for a matching rule.

**Cause 2: the call is a type that a hook can't wave through.** A hook's `"allow"` leaves the prompt in place for an MCP tool marked `requiresUserInteraction`, for a read from a network path, and for a connector tool your organization set to `ask` when that setting reaches Claude Code in the session.

**Cause 3: the tool needs a person.** From Claude Code v2.1.292, a mod's `tool.check` approval doesn't remove the prompt for a tool that requires user interaction, such as `AskUserQuestion` or an MCP tool marked `requiresUserInteraction`.

**Cause 4: the session is in plan mode.** There, a hook's `"allow"` does nothing for a file edit or any other call that isn't read-only. The call gets the prompt, block, or approval it would get without a hook, although any `updatedInput` from the hook is still applied. `ExitPlanMode` is the exception: answered with `"allow"` and `updatedInput`, it runs unprompted. A `tool.check` mod can't approve non-read-only calls in plan mode either, though it can block them. Approving the plan or switching to another permission mode lifts this limit.